**Sending a conversation for token counting in the Claude API**

A whole back-and-forth conversation can be counted in one call to the Claude API's `POST /v1/messages/count_tokens`, up to a ceiling of 100,000 messages per request. Each turn is written as an object with two required parts, `role` and `content`, and a lone `user` turn is also valid input. The array of these objects is passed in the body parameter named `messages`.

```json
[
  {"role": "user", "content": "Hello there."},
  {"role": "assistant", "content": "Hi, I'm Claude. How can I help you?"},
  {"role": "user", "content": "Can you explain LLMs in plain English?"}
]
```